A team is porting its Slack-style incident bot from TypeScript to Go. In the TypeScript version, calling `setMessagesParams()` inside the loop dropped the current reply, so the same turn was sent again. The Go port changes a parameter at the same point, yet the unwanted reply stays in the history.

Both versions use the tool runner, the beta SDK helper that loops over Messages API requests, runs the tools Claude calls, and records the conversation. The Go SDK's runner differs from the other SDKs here: it always appends the assistant message and tool results, unconditionally. Modifying the public `runner.Params` field does not suppress that append.

```go
runner.Params.MaxTokens = 2048
```

That assignment affects the next API request and nothing more. The team should expect the history to grow as usual in Go and should not rely on a parameter change to discard a turn.